**Why the polling loop never sees "finished"**

Hannah, a data engineer at a university library, wrote a loop that fetches the record of a Claude Managed Agents deployment execution every minute. She expected it to show the agent's session moving from started to done so that she could begin an import job. Nothing she reads describes that progress.

Her loop calls the Claude API's beta Get Deployment Run endpoint, `GET /v1/deployment_runs/{deployment_run_id}`, which returns a `BetaManagedAgentsDeploymentRun`. This object, the deployment run, records only whether session creation succeeded or failed. It does not track the session's lifecycle.

The endpoint suits the question "did this execution manage to create its session?" It cannot tell Hannah when the session ends, so she stops treating the run as a completion signal. She keeps the call for checking creation, where the sample response shows a `session_id` field and an `error` object.